**Decision guide: which Claude for Manufacturing process fits your role**

Claude for Manufacturing, Anthropic's plugin for manufacturers, has 17 skills across sales, quality, operations, supply chain, design and setup. A skill may handle a single task or run several in order, taking a job forward until a person needs to review it.

**If you are an estimator with a new job to price,** ask Claude to read the customer's request, list what's missing, compare costs on similar jobs and draft the quote for release. The Oracle NetSuite connector supplies actual orders, inventory, production steps and job costs.

**If you are a quality engineer with a failed inspection,** have Claude document the failure, search past reports for the same problem, rank likely causes and draft the corrective action report. Through Microsoft 365, it finds procedures, supplier emails and exported reports in shared folders and inboxes.

**Technicians facing a breakdown** can give Claude the sensor exports, repair notes, photos and manual. Claude ranks likely causes, and the technician checks them and decides on next steps.

**Buyers who need another supplier** can have Claude prepare the request for quotes, then compare the returned bids.

**Engineers choosing among designs** can use the Autodesk Fusion connector. Claude generates variations from an existing model, scores them against the engineer's targets and drafts a decision memo.

**Plant managers** can have production data compiled into one report covering output against target, equipment downtime, and the cost of the downtime and missed output.

**If your operation differs,** organizations can build on the skills, which Anthropic calls a starting point. It said on November 12, 2026 that it planned to add new ones over time.